**Q: New to this. When Claude Sonnet 5.6 declines a request, do I have to write the retry logic myself, or can the API try another model for me?**

Either approach works. For a retry on the server, use server-side fallback, which is in beta and limited to the platforms that support it. Opt in to the default fallback by adding this field to your Messages API request:

```json
{
  "fallbacks": "default"
}
```

Send it together with the `server-side-fallback-2026-07-01` beta header. The refusal category then determines which model retries the request, and some categories have no fallback model.

For a retry in your client, you have two choices: the SDK middleware, or your own code that sees `stop_reason: "refusal"` and resends the request to another model.